A `finally` block guards every exit from Anthropic's example Python async tool loop for the Claude Messages API, including exits caused by a failed request or by an error during a wait. It adds to `messages` the final results that the loop didn't send. For each call that is still running, meaning its latest result has `status: "running"`, it stops the underlying work and ends the call with a `failed` result in `messages`.